A custom furniture workshop's agent draws up a cut list, then asks the workshop's app to confirm a timber price. The supplier takes twelve days to answer. Worried about the cut list, the developer considers sending dummy messages to keep things alive.

On a Docker Compose deployment of self-hosted Claude Managed Agents, that isn't needed here. A session waiting for your client or a worker to answer a tool call keeps its volume, the storage behind `/workspace`, for as long as it waits. The cut list is still there on day twelve.

The outcome differs if the agent had finished its turn with no tool call waiting. That idle session's volume is removed 7 days after its last turn unless `CMA_SANDBOX_WORKSPACE_KEEP` sets another period. A session that continues without its volume gets new clones of its repositories and none of its other files.